**`bedrock_entrypoint.py` deletes stale state before fresh sessions**

`bedrock_entrypoint.py` in the long-horizon coding agent demo (the archived anthropics/riv2025-long-horizon-coding-agent-demo) deletes stale `agent_state.json` files instead of trying to update them. It does this before starting the background thread, and only for fresh sessions, not resumed ones:

```python
# Before starting the background thread (only for fresh sessions, not resume):
if not resume_session:
    for stale_path in [
        AGENT_RUNTIME_DIR / "generated-app" / "agent_state.json",
        AGENT_RUNTIME_DIR / "agent_state.json",
    ]:
        if stale_path.exists():
            stale_path.unlink()
            print(f"🧹 Removed stale agent_state.json at {stale_path}")
```

When the file is absent, `claude_code.py` creates it fresh on startup with `desired_state: "continuous"`.